A log-search tool that Hiro wrote for his operations team matches forty files. He is weighing two designs: hand back every file's text, or only say where each file is and what it is.

The Model Context Protocol (MCP) schema, version 2026-07-28, has a block for each design, and both can appear in a prompt or tool call result. `EmbeddedResource` (`type: "resource"`) carries the actual contents. `ResourceLink` (`type: "resource_link"`) has no contents field; it identifies and describes a resource through its URI and metadata.

```json
{"type": "resource", "resource": {"uri": "file:///logs/app.txt", "text": "Started"}}
{"type": "resource_link", "uri": "file:///logs/app.txt", "name": "app.txt"}
```

Hiro picks links for the forty matches and embeds a file only when its contents belong in the result. He keeps in mind that links returned by tools may not show up in `resources/list`.